Install Messenger, the skill in the Intercom plugin for Claude Code that adds the Intercom chat widget to an app, supports React, Next.js, Vue, Angular, Node.js, Python, PHP, Ruby and more. It is invoked with `/intercom:install-messenger` followed by the chosen framework, and it scaffolds a secure Messenger integration for that framework. For React, the command is:

```
/intercom:install-messenger react
```